To work with the no-cows board from inside Claude, the connection runs through the no-cows MCP connector. The plugin that provides this access to the board is called No Cows, and it appears among the plugins in the Claude marketplace on claude.com, at https://claude.com/marketplace/plugins/no-cows.